**Q: To be safe I put "Always start a workflow run" in my Claude Managed Agents system prompt. More agents should mean better coverage. Any downside?**

Cost is the downside. Every agent in a dynamic workflow run uses tokens, and an "always" instruction asks for that spend on every task, including ones that don't need a run.

You're right that the `system` prompt needs a line about runs: in Managed Agents (beta), the `workflows` setting only grants the ability, and the prompt tells the agent when to use it. That line shouldn't be unconditional, though. Name the kind of task that warrants a run, and keep runs to those tasks. Work with many pieces fits, so something like "Start a workflow run only when the task involves hundreds of documents" does the job.